**Checking a model ID before sending a plain JSON schema**

Is your `model` value among the following? From the 4.x versions: `claude-haiku-4-5-20251001`, `claude-opus-4-5-20251101`, `claude-sonnet-4-6`, `claude-opus-4-6`, `claude-opus-4-7` and `claude-opus-4-8`. From the 5.x versions: `claude-haiku-5-5`, `claude-sonnet-5`, `claude-sonnet-5-5`, `claude-sonnet-5-6`, `claude-opus-5`, `claude-opus-5-5`, `claude-opus-5-6`, `claude-fable-5`, `claude-fable-5-1`, `claude-fable-5-2`, `claude-mythos-5`, `claude-mythos-5-1` and `claude-mythos-5-2`. One more ID, `claude-mythos-preview`, completes the set. Each of these Claude models can follow a schema passed as plain JSON in `output_config.format`, which is structured outputs with a raw JSON schema.